Look for Claude's tool calls in the same place as its written reply. The Claude API builds message content as an array of blocks, with `text`, `image`, `tool_use` and `tool_result` among the types, so generated text and a tool call can share one message. The `assistant` role holds what Claude produces, while `user` messages hold client content and tool results. To find the calls, go through the assistant message's content array and pick out each block whose type is `tool_use`.